Players of an interactive-fiction app can fix a typo in a move they made several turns ago. On Claude Fable 5.2, the next move after such a fix fails, and the app's automatic retries fail identically:

```text
messages.5.content.0: Invalid `signature` in `thinking` block. The block is bound to a different conversation.
```

This 400 error comes from the prefix check, which Claude Fable 5.2 applies to each request to catch edits to earlier turns. Once `system`, `tools`, or earlier messages change mid-conversation, the thinking that already follows the change is invalid. The app edited an old message and then sent those later thinking blocks back. Resending the same request body never clears the error. The rest of the message gives the options: remove the block, or set `thinking.block_binding.prefix_mismatch_behavior` to `"drop_block"`, which requires the `thinking-binding-controls-2026-08-01` beta header.